# Troubleshooting custom tool calls in Claude Managed Agents

This entry applies to tools declared with `type: "custom"` through `POST /v1/agents`, a beta endpoint that requires `managed-agents-2026-04-01` in the `anthropic-beta` header.

**The tool's code never executes.** The agent does not run custom tools. Your API client does. Check that the client handles `agent.custom_tool_use` events, since every call is delivered as one and the event says what to do next.

**It is unclear whether a call may run.** Read `evaluated_permission` on the event. The server evaluates the tool's `permission_policy` for each call and records its decision there.

**No confirmation is ever requested.** A custom tool's policy defaults to `always_allow`. Set `{"type": "always_ask"}` to require a `user.tool_confirmation` first, or `{"type": "auto"}` to have the server judge each call and allow it, ask, or refuse it.

**The client skips a step on ask.** An allow decision needs two actions: run the tool, then send `user.custom_tool_result`. An ask decision adds a step in front. Answer with `user.tool_confirmation` naming the event id, and only if that answer allowed the call, run the tool and send `user.custom_tool_result` for the same id.

**A result was sent and nothing changed.** The call may have been denied. On deny the client should not run the tool at all. The server closes the call itself with an error result, ignores any result the client sends for that id, and the agent continues.

**An `auto` tool is denied unexpectedly.** The server denies calls it judges high-risk. A call it cannot judge evaluates to ask, or for some causes to deny, for example when the organization is out of credits or has reached a spend limit.